**A 9am task that runs at 11pm**

A computer that stays asleep all day can cause a Claude Code Desktop local scheduled task set for 9am to execute at 11pm. The late execution is a catch-up run, which Desktop starts on wake for the most recently missed time. Prompts for time-sensitive work should account for this. An example is "Only review today's commits. If it's after 5pm, skip the review and post a summary of what was missed." Conditions like that one, placed in the prompt itself, are the guardrails.